# Worked Example: An Owner Loses a Laptop

Priya is an owner, though not the primary owner, of a Claude Enterprise organization. She left her laptop on a train with Claude Code signed in. Marco, an administrator, turns to the Claude Admin API's Sign Out User endpoint, `POST /v1/organizations/users/{user_id}/sign_out`, a beta that his organization has enabled. Each of his requests carries `anthropic-beta: admin-user-sign-out-2026-10-08`.

**Attempt one: `403`, `cannot_sign_out_owner`.** Priya is an owner, and the token Marco used cannot sign out owners or members with owner permissions. In a Claude Enterprise organization, an API key with the `write:members` scope can, so he switches to one. Had Priya been the primary owner, no key or token would have worked.

**Attempt two: `503`.** Marco sends the identical request once more, which is how a sign-out is finished after a `503`. Anything the interrupted call had already ended remains ended.

**Attempt three: `200`.** Priya's sessions are over, and the OAuth tokens issued to her for this organization are ended, so Claude Code on the lost laptop must sign in again. Marco notes the time, because a token can keep working for up to an hour even though it nearly always stops at once.

**What is still open.** Marco asks Priya what else the laptop could use. Signing out leaves API keys working, does not touch OAuth tokens that were not issued for this organization, and does not stop her Claude Code cloud sessions and routines. An API key stored on that machine needs separate attention.